**I noticed `vault_ids` on the Managed Agents session update call. Can I use it to attach a vault to a session after it's been created?**

Not at present. The Claude API's beta Update Session endpoint (`POST /v1/sessions/{session_id}`) does define `vault_ids` as an optional array of strings, meant to hold vault IDs of the form `vlt_*` to attach to the session. The field is reserved for future use, though, and isn't supported yet.

Setting it doesn't get quietly ignored: the API rejects any request that sets `vault_ids`. Leave it out of the body, especially if you build update requests by copying from a session object, since the session object has a `vault_ids` field too.